Email Design & Copy - Automations.app is a plugin listed in the Claude marketplace on claude.com. It bundles three kinds of work into one pack: email design, email copy and an email writer. The starting input is a website URL, and a brand kit can be supplied as well but is optional. From these the plugin creates subject lines, preheaders, calls to action and responsive email HTML.